`com.anthropic.models.beta` and `com.anthropic.models.beta.messages` look alike but hold different things in the Claude API Java SDK. The shorter prefix contains `AnthropicBeta`, the beta-flag constants. The longer one contains the types for the beta messages endpoint reached through `client.beta().messages()`, such as `BetaMessage` and the beta `MessageCreateParams`.

```java
import com.anthropic.models.beta.AnthropicBeta;
import com.anthropic.models.beta.messages.BetaMessage;
```